A design manager has years of style rules scattered across emails and old PDFs. She wants to gather them into one file for Claude and needs an outline to sort them under.

The applying-brand-guidelines example skill in Anthropic's claude-cookbooks repository offers one. A skill is a package of instructions, code and resources that Claude loads for a task, and this one's SKILL.md groups the rules of its sample company, Acme Corporation, into eight parts. Brand identity comes first. Visual standards cover the color palette, typography and logo usage. Document standards give rules per format. Content guidelines hold tone of voice, standard phrases and data presentation. Quality standards, application instructions, scripts and notes make up the remaining four.

Under that outline, her logo rules would go in visual standards, her approved sign-offs in content guidelines, and her final review list in quality standards.